**Header's gone from our Claude Skills API requests. That's the whole migration, isn't it?**

No, removing `anthropic-beta: skills-2025-10-02` changes the response shapes, so the code that reads them has to change too. Four updates are needed:

- The Skill's label moves from `display_title` to `display_name`.
- The pointer to the newest version moves from `latest_version` to `latest_version_id`.
- `source` is now an object such as `{"type": "custom"}`, so read `source.type` where you used to compare `source` with a string.
- Any epoch-microsecond version you stored, such as `"1759178010641129"`, should be replaced with the version's `id` (for example `"skver_01AbCdEfGhIjKlMnOpQrStUv"`) or with `latest`.

Check delete calls as well, since `DELETE /v1/skills/{skill_id}` now removes every version along with the Skill.